Some agent proxy rules add a managed credential to the outbound session requests they allow. To learn which credential a newly created rule attaches, look up the rule's `ccr_agent_proxy_rule_created` activity in the Claude Compliance API feed (`GET /v1/compliance/activities`). The credential's ID, shaped like "apc_01HX...", appears in `injected_credential_id`. A rule that adds no credential leaves that optional field unset, so code that reads it has to allow for a missing or null value.